**Directory sync and finishing a member's offboarding**

**Directory sync**, on the **Members** page at claude.ai, holds the **Check for updates** option that helps when a removed member of a Claude organization is still listed and the identity provider manages membership through SCIM. The steps run in this order:

1. Select **Sign out everywhere** in the member's row menu to end their sign-ins.
2. With SCIM, have an Owner select **Check for updates** under **Directory sync**, then **Sync** in the dialog.
3. Once any sync finishes, check the **Members** page again, and contact Anthropic support if the member remains.